# Administrator's checklist before turning on PR Steward

PR Steward is an agent that works on a team's open GitHub pull requests, pushing commits for review feedback, failing checks and merge conflicts. It is in public beta. Go through these items before enabling it.

**1. Check your role.** Turning on PR Steward takes an Owner role or the Claude Ship Admin permission in your Claude organization.

**2. Check the plan.** The Claude organization must be on a Team or Enterprise plan.

**3. Check for exclusions.** PR Steward is unavailable when any one of these applies to the organization:

- Zero Data Retention is enabled.
- The HIPAA configuration is applied.
- Customer-managed encryption keys are in use.

**4. Check where the repositories live.** Both github.com and a connected GitHub Enterprise Server instance on port 443 are supported.

**5. Plan for cost.** The organization's usage credits pay for PR Steward, and billing is by tokens. The agent starts out with no spend limit of its own. Setting one takes an Owner role, so someone who holds only the Claude Ship Admin permission needs an Owner for this step.

**6. Review branch protection.** PR Steward is designed not to approve or merge pull requests. Use branch protection to require the approvals that you want before anything merges.

**7. Decide about bots.** Pull requests opened by a bot are skipped unless the repository is on github.com, is set to **On**, and lists the bot. A repository on GitHub Enterprise Server therefore doesn't qualify. On a listed bot's pull request, PR Steward starts automatically only after a check fails.